**Comparison: developer tier and categories on the PubMed plugin listing**

The Claude marketplace attaches two kinds of label to its PubMed plugin, and they answer different questions. The plugin itself is presented as a "PubMed MCP server for searching biomedical literature and research articles" (MCP abbreviates Model Context Protocol). The developer tier and the categories add information that this sentence does not carry.

| Label | Question it answers | Value for the PubMed plugin |
|---|---|---|
| Developer tier | Has Anthropic verified the developer's identity? | Verified |
| Categories | Under which headings is the plugin listed? | Data; Research; Health and life sciences; Medicine; Papers and articles; Reference docs |

**The tier is about the developer.** PubMed's tier is Verified. According to the marketplace, a plugin with this tier comes from a developer whose identity Anthropic has verified. The definition does not mention subject matter, so the tier alone does not tell a reader that the plugin deals with biomedical research.

**The categories are about classification.** Six apply to the PubMed plugin. Medicine and Health and life sciences point to its field, while Papers and articles echoes the "research articles" in its description. Data, Research and Reference docs complete the set. None of these headings says anything about who built the plugin.

Someone asking whether the PubMed plugin suits a search for medical papers reads the description and the six categories. Someone asking whether Anthropic has confirmed the developer's identity reads the tier, where the answer for PubMed is Verified.